A business school lecturer preparing a session on AI at work wants a founder's view on whether agents will spread beyond programming. Andrew Lee, CEO of Tasklet, gave one in Anthropic's case study on his company, which builds cloud-based business automation agents on Claude. "2025 was the year of coding agents," Lee said. "We think 2026 will be the year of general purpose knowledge work agents." The lecturer should present the two halves differently: the first is Lee's reading of 2025, and the second is a forecast, marked by his words "We think." It also comes from someone building in that category, since Tasklet's customers used its agents for knowledge work such as email triage, multi-source research and competitor monitoring.